**Q: Our Zoom Contact Center app will also run in a PWA flow. How should we get the user's identity? I was going to read it off a request header.**

If that header is `x-zoom-app-context`, change the plan. The security and identity guidance in the partner-built Zoom plugin for Claude, found in Anthropic's knowledge-work-plugins repository, says that for PWA (progressive web app) flows an integration should not depend on the `x-zoom-app-context` header.

For Contact Center app scenarios, where the app is a webview embedded in the Zoom client, the plugin says to use explicit user/session identity refresh paths. It names two: `authorize` and `getAppContext`.